A Claude Code slash command can receive input through positional placeholders such as `$1` and `$2`, or through `$ARGUMENTS`, which should capture everything passed to it. A tester confirms that both mechanisms work, then looks at bad input: the command should deal gracefully with arguments that are missing and detect arguments that are invalid. In testing-strategies.md, from the command-development skill of Anthropic's plugin-dev plugin, this work is Level 4, argument testing.